**Why Claude for Manufacturing asks for documents before questions**

Claude for Manufacturing is a plugin in the GitHub repository anthropics/claude-plugins-official, and its `onboarding` skill sets the plugin up for a particular plant. Step 2 of that skill is bulk document intake. It rests on an observation about plants: the answers to half of the setup interview almost always exist already, in documents that nobody thought to hand over. The step asks for those documents at the start, reads them, and turns the interview that follows into "confirm or correct".

The position of the step is deliberate. It comes after Step 1, which establishes which connectors to plant systems are live, so the request never includes a document that a connector already covers. A plant whose ERP (NetSuite or Infor M3) is connected is not asked to upload a part master. Each covered line carries the tag `(skip — <system> is connected)`, and these tags are produced line by line from Step 1's results, never from a fixed list.

The request names exact documents in four groups: production and maintenance data, quality, quoting and commercial, and plant setup. It opens with: "Drop in whatever you have from this list — any count, any format. I'll read through them and only ask what they don't answer."

The skill reads the files under a rule called "classify first, deep-read second". The first pass looks only at a header row or a first page, enough to decide what the file is and which later step it belongs to. A file is read in full only if it routes to a step, and only for what that step needs, so a quality manual is not read cover to cover to find a certificate date. A file that cannot be identified goes on the gaps list, where it is named and asked about in one line.